**Why a small early edit causes a Claude cache miss**

Two Claude Messages API requests that look almost alike can still fail to share a cache entry, since a close match doesn't count. Everything up to the cache breakpoint must equal a recent request at the byte level. Position matters as well: tool definitions are hashed ahead of the system prompt, and the system prompt ahead of the message history. An edit to `tools` therefore invalidates the cache for the whole conversation. This `tools`, `system`, `messages` sequence is how prompt caching hashes the request prefix.